Enterprise-tier input sanitization, in Anthropic's guide "Zero Trust for AI agents", means content filtering with known attack pattern detection. Enterprise is the tier that the guide says most organizations with significant deployments should target. The implementation deploys pattern matching for known injection techniques, filters encoded payloads, and blocks inputs that contain suspicious instruction patterns, all before the data is passed to the agent.